**Routing a Safety Case to the right Google Cloud project**

An organization running several projects on Claude Models on Google Cloud (Anthropic managed) may need to know which project and caller a flagged message came from. Read the message with the beta Safety Cases API and check its recorded sender in `actor`. The project's number is in `provider.project_number`, and the caller's identifier is in `subject`. If Anthropic recorded no sender, `actor` is `null`; otherwise these fields arrive in a `federated_actor`.